In commercial banking, the credit decision belongs to the banker, but the preparation behind it can be handed to Claude: pulling the spreads, running the ratios, and giving the writeup its structure. The resulting drafts are produced in Excel and include covenant analysis, financial spreads, underwriting models, and credit memos. Anthropic offers this to commercial bankers as part of Claude for Financial Services.